**Who can issue a key for managing Claude in Slack**

A developer who wants to set up Slack channels for Claude from code needs a key that one person alone can make: the organization's primary owner. That person opens **Organization settings > API** in claude.ai and assigns two scopes. Keep the number of holders small, because one of those scopes also permits deleting a channel's data and changing network access and credentials. That powerful scope is `write:claude_tag`, and its companion is `read:claude_tag`. Both belong to the Claude Tag API, which is in beta on the Claude Enterprise plan.